A museum's trip-planning chatbot seems to work harder than simple visitor questions deserve, and its developer has been adding lines like "don't overthink this" to the prompt. The Claude API has a direct control for this: the effort parameter, which governs how much thinking, tool calling, and self-verification the model does.

If she never chose a level, she is getting the model's default, and on the Messages API that default differs by model. It is `medium` on Claude Opus 5.5 and `high` on both Claude Sonnet 5.5 and Claude Fable 5.2.

Lower effort usually costs less per task and is often faster. How much accuracy it gives up depends on the task and the model, so she should try two or three levels on a sample of real visitor questions, each level in a separate session, before picking one.